An engineering manager is asked by her team whether their plan includes the new way of seeing all their coding sessions on one screen, and how they would turn it on. The feature is agent view in Claude Code. Anthropic made it available on May 11, 2026, as a Research Preview on Pro, Max, Ultra, Team, Enterprise, and Claude API plans. It is opt-in, so each developer who wants it starts by running this command:

```
claude agents
```

One condition matters for a team planning to run many agents side by side: Anthropic stated that usual rate limits apply. The manager can tell her team to check their plan against that list, opt in from the terminal, and keep in mind its Research Preview status at launch.